Motley AI, a plugin in the Claude marketplace, changes how Claude answers questions about a connected business database. According to its listing, Claude uses Motley's shared definitions (metric definitions, dimensions and table relationships) instead of writing one-off SQL. The listing gives two results of this approach: numbers stay consistent, and users can see how each number was calculated.